**One assistant turn has two thinking blocks back to back, followed by a tool call I haven't answered yet. May I keep one and drop the other?**

No. On Claude models with preserved thinking, such as Claude Sonnet 5.6, thinking blocks within a turn that have no other block between them are checked as a group. You either omit the whole group or omit none of it.

In your case, keep both. The tool call is still open, and while that is so you should send that turn's thinking back to the Claude API. Doing so lets Claude complete the tool round with its reasoning available.